A solo developer at a tutoring startup knows her product needs to work with Zoom, but she cannot tell which of Zoom's many developer products fits her idea. The partner-built Zoom plugin in Anthropic's knowledge-work-plugins GitHub repository includes a skill for this decision, named `choose-zoom-approach`. A skill is a set of instructions for Claude, kept in a `SKILL.md` file. This one helps choose the right Zoom architecture for a use case, and it applies when deciding between REST API, Webhooks, WebSockets, Meeting SDK, Video SDK, Zoom Apps SDK, Zoom MCP, Phone, Contact Center, or a hybrid approach. Its frontmatter, the block of settings at the top of the file, includes these lines:

```yaml
name: choose-zoom-approach
user-invocable: false
```

The `user-invocable: false` setting marks the skill as one the user does not invoke directly.